While rerunning a test by accident, the developer of a wine cellar app notices that Claude gave two different founding years for the same vineyard. The prompt sent to the Claude API was identical both times.

That accident is the basis of best-of-N verification, an advanced technique for catching hallucinations (factually incorrect or context-inconsistent output). The developer runs the same prompt through Claude multiple times and compares the outputs. Where they disagree, as with the founding year, the inconsistency could indicate a hallucination.

In the app, this means collecting several responses per vineyard note, lining up the stated facts such as years, regions and grape varieties, and flagging mismatches for review. A mismatch signals a possible fabrication rather than proving one. The method also doesn't eliminate hallucinations, so critical information still gets validated independently.